**My firewall will block the agent's web searches from a self-hosted sandbox too, and outbound traffic is locked down by default anyway. Correct?**

Both assumptions are wrong. A Claude Managed Agents self-hosted sandbox comes with no default egress restriction. Its outbound access is whatever your VPC or firewall allows, so you have to restrict it.

Those rules won't touch `web_search` or `web_fetch`, because both tools run on Anthropic's servers in cloud and self-hosted environments alike. They are controlled in two other places. The agent toolset has `enabled` for turning a tool off, plus `allowed_domains` / `blocked_domains` for limiting it. The organization's web settings on the Console's Capabilities page govern them as well.